**Our outbound proxy logs show three different beta values during one dreaming run in Claude Managed Agents. Is something misconfigured?**

Three is what a full dreaming workflow involves, because each type of call has its own beta header:

| Call type | Beta header |
| --- | --- |
| Session calls | `managed-agents-2026-04-01` |
| Memory store calls | `agent-memory-2026-07-22` |
| Dream endpoints | `dreaming-2026-04-21` |

A typical run touches all three. You create and poll the dream (a research preview job that reorganizes a memory store using past transcripts), review its output with the Memory Stores API, then attach that output store to a new session. If your logs show those values on those calls, they match what the platform expects. The SDK picks the right header per call.